Bad map data has reached a bike courier company, and its routing agent on self-hosted Claude Managed Agents is sending riders down closed streets. The on-call developer's runbook says to find every active session, stop each one by hand, and somehow keep new jobs from arriving.

Since December 9, 2026, when self-hosted Claude Managed Agents gained the ability to pause an agent, one request has covered both steps. Pausing interrupts the agent's running sessions, and it refuses new work until you unpause the agent. The developer pauses the routing agent, corrects the map data, and then unpauses it so that it accepts jobs again.

A pause is not a guarantee that everything has stopped, because some work can continue during a pause. The developer should not treat the paused state as proof that all of the agent's activity has ended.